**Printing uncapped members correctly**

Members without any cap come back from the Claude Enterprise Spend Limits API with a null amount, which is different from `"0"` (included usage only). A report should show them as unlimited, and the expression `effective_limit.amount or "unlimited"` does that. The member's ID sits on the row's scope and should be read only after the scope's type proves to be `"user"`. Both habits apply to the rows of the Python SDK's `effective.list` method:

```python
client = anthropic.Anthropic()

for effective_limit in client.beta.organization.spend_limits.effective.list(
    user_ids=["user_01JkLmNoPq"], limit=100
):
    if effective_limit.scope.type == "user":
        print(effective_limit.scope.user_id, effective_limit.amount or "unlimited")
```